**`VIDEO_SDK_SESSION_NAME`**

`VIDEO_SDK_SESSION_NAME` is the session/topic identifier in the Video SDK Unity reference of the Zoom Plugin, a partner-built Claude plugin hosted in anthropics/knowledge-work-plugins. The reference marks it "Runtime" in the Required column rather than "Yes". Its value is not looked up in Zoom Marketplace; it is generated by the game or app workflow.